**Worked example: a command hook that rejects unsafe file paths**

Suppose a Claude Code plugin needs to stop unsafe file writes. The hook-development skill in Anthropic's plugin-dev toolkit supplies the pieces for a command hook, which is a bash script run for deterministic checks.

First comes the matcher, the pattern that selects tools by name. An exact match such as `"Write"` covers one tool, `"Read|Write|Edit"` joins several with pipes, `"*"` covers all tools, and a regex like `"mcp__.*__delete.*"` catches all MCP delete tools. Matching is case-sensitive, so `"write"` would not match `Write`.

Next, the script validates its input, which the skill says command hooks should always do. It reads stdin, extracts the tool name with `jq -r`, and tests its format before examining the path:

```bash
#!/bin/bash
set -euo pipefail

input=$(cat)
tool_name=$(echo "$input" | jq -r '.tool_name')

if [[ ! "$tool_name" =~ ^[a-zA-Z0-9_]+$ ]]; then
  echo '{"decision": "deny", "reason": "Invalid tool name"}' >&2
  exit 2
fi

file_path=$(echo "$input" | jq -r '.tool_input.file_path')

if [[ "$file_path" == *".."* ]]; then
  echo '{"decision": "deny", "reason": "Path traversal detected"}' >&2
  exit 2
fi

if [[ "$file_path" == *".env"* ]]; then
  echo '{"decision": "deny", "reason": "Sensitive file"}' >&2
  exit 2
fi
```

A path containing `..` is denied as path traversal, and one containing `.env` is denied as a sensitive file.

Each rejection writes to stderr and exits with `2` because that code marks a blocking error whose stderr is fed back to Claude. Exit `0` would mean success, with stdout shown in the transcript, and any other code is only a non-blocking error. Complete versions are in the skill's `examples/validate-write.sh` and `examples/validate-bash.sh`.